Linked billing (beta) on the Claude Platform has a different starting point for each side. A third-party platform adds support by creating an app in Console and following the steps in the docs. A Claude Platform customer links its organization from any supported platform, and can find the platforms that offer linked billing on Claude Marketplace.